**Questions and answers on events in the Claude Managed Agents cookbooks**

Sessions on Claude Managed Agents, Anthropic's hosted agent runtime, stream events. These answers point to notebooks in anthropics/claude-cookbooks.

**Must every notebook write its own event loop?**
No. After `CMA_iterate_fix_failing_tests.ipynb` walks through the loop line by line, its `match ev.type:` block is factored into the importable `utilities.stream_until_end_turn`. The helper does not cover `requires_action` idle bounces, which custom-tool agents face in addition to `end_turn`. For that reason `CMA_gate_human_in_the_loop.ipynb` and `CMA_with_mongodb_atlas.ipynb` write the loop inline.

**Where are thread events for a team covered?**
`CMA_coordinate_specialist_team.ipynb` covers `thread_created` and `thread_message_received`. There, a coordinator configured through the `multiagent` field assembles a sales proposal with three specialists that have scoped toolsets: a researcher that searches the web, a librarian that reads files, and a pricer that follows rules. The notebook explains why tools are scoped by role, and the coordinator consults an `advisor` roster entry before writing.

**Can subagent text be seen as it is produced?**
Yes, through per-thread `event_deltas`. `CMA_watch_subagents_live.ipynb` shows this with a curriculum-planning team built on the specialist-team notebook's shapes. It also introduces `initial_events` on session create, versionless `agents.update`, and model `effort` set per agent as a cost lever.

**Which events belong to Outcomes?**
`CMA_verify_with_outcome_grader.ipynb` covers `user.define_outcome` and the `span.outcome_evaluation_*` events. In its grade-and-revise loop, a stateless grader tests a writer's cited research brief against a rubric by fetching each URL and checking each quote. Revisions continue on that feedback until the brief passes, and the notebook teaches how to write a rubric the grader can act on.